**Claude Tag Bundles and their plugins**

A Claude Tag Bundle supplies Claude with tools in whichever Slack channels and workspaces it is attached to. One thing a Bundle can do is load plugins into Claude's sessions. A plugin brings components with it, such as skills, hooks, and MCP servers, and this is how each team's workflows reach Claude in Slack.

The list of plugins on a Bundle can be managed programmatically through the Claude Tag API. That API is in beta, uses the beta header `experimental-claude-tag-2026-10-21`, and is open only to Claude Enterprise organizations.

Three jobs suit the Bundle plugins endpoints. An organization can keep the plugins that Claude should load in Slack as a version-controlled list, it can hand a plugin to a team from a pipeline, and it can make a plugin stop loading in Slack. Uploading a plugin or editing what it contains is a separate job that belongs to the Plugins API.

Beyond the general Claude Tag API prerequisites, two things must be in hand before the first call. The first is the Bundle's ID, which begins with `capp_`. The second is an Enterprise Admin API key, stored in `ANTHROPIC_API_KEY`, that carries these scopes:

| Scope | Purpose |
|---|---|
| `read:claude_tag` | Reading the plugins on a Bundle |
| `write:claude_tag` | Changing the plugins on a Bundle |
| `read:plugins` | Looking up the IDs of the organization's plugins |

Reads and updates both answer with an object whose `type` is `bundle_plugins`. It names the Bundle in `bundle_id` and lists the plugins in the `plugin_ids` array, which can contain plugins that don't load, such as deleted ones.